A hobbyist built a trivia game that has Claude write fresh questions, and he's reluctant to share it with his online club. He assumes he'd need an API key and would get a bill for every round played.

With an artifact that uses Claude, neither applies. This is a small app made in Claude that calls Claude directly, and it needs no API keys and costs its creator nothing. Sharing is free whether 10 people or 10,000 use it, because each player signs in with a Claude account and usage counts against that person's own plan limits. His limits aren't drawn down by their games. The same holds at work: on Team and Enterprise plans, people in his organization can use an artifact he shares without adding cost for him.